In its input-parsing step, the Apollo plugin's `sequence-load` skill for Claude Code and Cowork translates the user's targeting criteria into Apollo search parameters. Each kind of criterion has its own parameter, and locations can go to either of two:

```
Job titles → person_titles
Seniority levels → person_seniorities
Industry keywords → q_organization_keyword_tags
Company size → organization_num_employees_ranges
Locations → person_locations or organization_locations
```

The skill later uses these criteria to search Apollo.io for people to add to an outreach sequence.